**I've been looking at Noibu's plugin for Claude for our shop, and my impression is that it only pulls in session, error, and conversion data. A colleague says it reaches further than that. Which of us has it right?**

Your colleague is correct. The Noibu plugin does connect Claude to a store's session, error, and conversion data through Noibu, but it also connects Claude to marketing, support, and commerce platforms. Its listing in the Claude plugin marketplace describes these as the platforms "that put insight into motion." The same listing says that by making both sets of connections, the plugin "bridges the gap between customer experience and revenue." That wording is the listing's own description of the ecommerce plugin, which pairs the store data with the platforms where a team acts on it.